**Q: I've never sent a request to Claude through Vertex AI. Where in Claude Academy do I learn the basics, like setup and keeping a chat going over several messages?**

Start with "Accessing Claude with the API", the first module of the Claude Academy course "Claude on Google Cloud". Its lessons cover accessing the API, Vertex AI setup and making a request, followed by multi-turn conversations, which is the lesson for your back-and-forth chat question. The module continues with system prompts, temperature, response streaming, controlling model output and structured data. It ends with the "Quiz on accessing Claude with the API", and the course uses Claude Haiku 4.5 as its model.